"Couldn't verify your organization's Remote Control policy" appears in Claude Code when it hits an error while reading the policy your organization sets for Remote Control, the feature for driving a local session from claude.ai/code or the Claude mobile app. It is related to the message "Couldn't verify Remote Control eligibility" and shares its remedy: retry when you have network access, or run `claude doctor` in your shell for details.